**Q: How can I see who in my organization asked for a particular connector, using the Claude platform's beta Connector Requests API?**

Call List Connector Request Requesters. This endpoint lists the members who asked for one directory connector, which you identify with `directory_connector_id` in the path:

```
GET /v1/organizations/connector_requests/{directory_connector_id}/requesters
```

Two details shape the result. The list has one entry per request, so the unit being listed is the request that a member made. The entries are also ordered newest first, which puts the latest request for that directory connector at the top and the earlier ones after it.